The Claude Cookbook "Tool choice" notebook, published May 15, 2024, builds an SMS chatbot in Python with the Claude API and gives it two tools. `send_text_to_user` sends a text message and has one required string input, `text`. `get_customer_info` has one required string input, `username`, and returns the customer's username, email, and previous purchases. Both Python functions are simple stand-ins, one printing the text and the other returning fixed purchase data:

```python
def send_text_to_user(text):
    print(f"TEXT MESSAGE SENT: {text}")

def get_customer_info(username):
    return {
        "username": username,
        "email": f"{username}@email.com",
        "purchases": [
            {"id": 1, "product": "computer mouse"},
            {"id": 2, "product": "screen protector"},
            {"id": 3, "product": "usb charging cable"},
        ],
    }
```